Seven of Ngozi's phone case listings on Amazon have problems reported against them. Some lack required details, one has been suppressed, and she has an hour to work out what to tackle first.

The `listing-issues` skill in the Amazon Selling Partner plugin is meant for this case. Amazon Selling Partner is a plugin on the Claude marketplace, currently in beta, that connects an Amazon Seller Central account to Claude. According to its listing, the skill fixes problems that surface as reported issues on a listing: attributes that are missing or invalid, and suppressions tied to an issue.

It works by reading a listing's issues, including their severity and enforcement, and prioritizing them. That ordering answers Ngozi's question of where to begin. Its stated scope is reported issues, so a suppression falls within it when an issue is attached. The plugin's listing adds that sellers review and approve every action.